**Q: Which Anthropic SDKs have their own Foundry package to install? Writing onboarding notes for a team with TypeScript, C#, and Go developers.**

All three of your languages do. Anthropic's client SDKs support Claude in Microsoft Foundry through either a platform-specific package or a client class, and TypeScript, C#, and Go each install a Foundry-specific package.

TypeScript:

```bash
npm install @anthropic-ai/foundry-sdk
```

C#:

```bash
dotnet add package Anthropic.Foundry
```

Go:

```bash
go get github.com/anthropics/anthropic-sdk-go/v2/foundry
```

Copy the names exactly, including the `/v2/foundry` ending of the Go path. If the TypeScript or Go developers authenticate with Microsoft Entra ID, they also install the Azure Identity library for their language.